**I've used Claude for a long while and know how to flag a single reply. What I want now is to lodge an actual complaint with Anthropic about harmful material. Is there a channel for that?**

Yes. Anthropic accepts complaints about harmful material, and also about other aspects of the online safety standards, so your complaint doesn't have to concern harmful content alone. The link for making one is in the Claude Help Center article "Report a Concern: Australian DIS Standard compliance", under the heading "How to report content to us". DIS Standard there stands for Digital Industry Standard. This complaint link is offered in addition to the "thumbs down" button on Claude's responses, which begins a report from within Claude.